Six regional companies sit under a container-leasing group's parent organization, and its PHP billing tool asks for Claude costs per project using the parent's key. The request returns `400`. One region doesn't have access to project tags, and the developer is tempted to drop the per-project view entirely.

A smaller change fixes it. In the Usage and Cost Analytics API (reports by project and project tag are beta, header `analytics-usage-cost-2026-08-24`), a parent's request that groups or filters by project fails when an organization it reads lacks that access. List the other five organizations in `organization_ids`, using the spelling that fits the client:

| Client | Parameter |
| --- | --- |
| curl | `organization_ids[]` |
| Java | `organizationIds` |
| PHP | `organizationIDs` |
| C# | `OrganizationIds` |
| Go | `OrganizationIDs` |

This tool needs `organizationIDs`. The other rules for parent organizations still apply to the narrowed request.